**Q: I'm new to scripting and want my Claude Code status line to say something like "8% of context used". Do I have to work out the math from token counts myself?**

You don't. Claude Code pre-calculates the percentage and includes it in the JSON session data that your status line script reads from stdin. Three fields cover this need:

- `context_window.used_percentage`: the percentage of context used
- `context_window.remaining_percentage`: `100` minus `used_percentage`
- `context_window.context_window_size`: the maximum context window size in tokens

```json
{
  "context_window": {
    "context_window_size": 200000,
    "used_percentage": 8,
    "remaining_percentage": 92
  }
}
```

Print `used_percentage` for "8% used", or `remaining_percentage` if you would rather see how much room is left.